**Checking the answer after a very long message in Claude Code**

A message can be too long for Claude Code to send in full. In that case its content is saved to a file that Claude can read, and the person who sent it should compare the reply with the original request to confirm that every part was addressed. Claude Code announces this with `Your message was too long to send to Claude in full, so it was saved to a file for Claude to read.`